Researchers who want AI tools for scientific discovery alongside Anthropic's bio-research plugin can get them through a separate binary download. The file is named `tooluniverse.mcpb` and is available at https://github.com/mims-harvard/ToolUniverse/releases. It installs the Harvard MIMS tool database MCP server, one of two optional servers that the plugin's `start` skill has Claude mention.